**`No route to host` in a Claude Desktop SSH session on a Mac**

`No route to host` is the error that a command returns when macOS blocks a Claude Desktop SSH session from the Mac's local network. It applies when the remote machine runs macOS and the command connects to another device on that network. The same command can succeed over `ssh` in a terminal, so a passing terminal test doesn't show that the Desktop session can reach those devices.